Before approving a new tool for her engineers, a team lead at a payroll software company wants to know what it will add to their setup. She has been asked about a plugin for analytics instrumentation and needs an inventory of its parts.

The Product Tracking Skills plugin, from the Claude plugin marketplace, adds eight things: seven slash-command skills and one background tracking watchdog agent. The seven skills are /product-tracking-business-case, /product-tracking-model-product, /product-tracking-audit-current-tracking, /product-tracking-design-tracking-plan, /product-tracking-generate-implementation-guide, /product-tracking-implement-tracking and /product-tracking-instrument-new-feature. Her engineers would run these by typing the command. The watchdog agent works differently: it runs in the background, monitors commits and flags gaps in telemetry coverage automatically.